A floor-plan editor draws its interface on a canvas, so Claude clicks by pixel position. The integration passes each position straight to the automation library, trusting that the Claude API has already checked it, and nothing guards against a point beyond the visible page.

No such check happens. For the browser use tool (`browser_toolset_20260801`), the input bounds and output conventions of each member tool are stated to Claude, and the API doesn't enforce them. The executor, the application code that runs the calls, has to validate inputs itself. Given this `input`:

```json
{ "target": { "type": "coordinate", "x": 640, "y": 360 } }
```

it should confirm that `x` and `y` fall inside its viewport before clicking. Output conventions are the executor's duty too; a `zoom` call, for instance, should return a cropped, upscaled image of the requested region.